Last week a startup CEO shared her pitch deck with several investors, and follow-up calls start tomorrow. She wants to know which parts of the deck they actually read so she can prepare for the right questions.

If the deck was shared through Papermark, the Papermark plugin for Claude can help. Papermark is a data room product, meaning a secure workspace for deal documents, and its Claude marketplace listing says users can review page-level analytics from Claude. Page-level means the reading data is broken down by individual pages of a document. The listing says these analytics let users "see exactly what buyers and investors are reading."

Once Claude is connected to her Papermark data room, she asks in natural language to review the page-level analytics for the deck, and she does so without leaving Claude.